A meal kit company's support bot got worse on the day it gained a new ingredient-substitution procedure. Delivery questions began drawing recipe advice. No one had tested the addition, because extra guidance seemed unable to hurt.

It can. The procedure is an Agent Skill, and a Skill can degrade an agent's performance in three ways: by triggering incorrectly, by conflicting with other Skills, or by providing poor instructions. Evaluation should therefore be required before any production deployment.

The test step has two parts. The Skill is evaluated in isolation, meaning alone, and then alongside the existing Skills, which is called coexistence testing. Before approving, the team verifies triggering accuracy, output quality and the absence of regressions across the whole active Skill set. Here, that means rerunning the delivery and billing evaluations with the substitution Skill loaded.